Kenji, an Owner of his publishing company's Claude organization, knows that a house-style skill exists in the organization's library. He wants the editors in `#copy-desk` to have it, but it isn't in the list he sees when he tries to add it to Claude Tag.

The list comes from a specific place. On a scope's page (the **Slack** page, a workspace's page or a channel's page, opened from the **Channels** tab at `claude.ai/admin-settings/claude-tag`), **Add** under **Claude's access** opens a dialog. Its **Plugins** and **Skills** tabs show the plugins and skills already on the **Skills and plugins** tab of **Claude's access**.

On a workspace's or channel's page, an Owner can also search the rest of the organization's library from that dialog. Kenji opens the `#copy-desk` page, selects **Add**, chooses **Skill**, and searches for the house-style skill there.